Adding even one Microsoft Purview label to an organization's blocklist makes Claude's Microsoft 365 connector refuse OneNote, Loop, and Whiteboard items, no matter how those items are labeled. Label checks themselves run on MP4 videos, PDFs, and Word, Excel, and PowerPoint files. Both rules belong to sensitivity label blocking, the Enterprise-plan beta that Owners and Primary Owners manage.